An IT administrator named Tomás has already linked GitHub to Claude Tag. The data team now wants Claude to work with their GitLab projects, and he has spent twenty minutes hunting through GitLab for a Claude app to install.

That app does not exist. GitHub access follows the GitHub App path, but GitLab has no Claude app, and Claude Tag reaches it another way. Tomás creates a GitLab user that exists only for Claude, adds that user to the groups or projects Claude should reach, and generates a personal access token for it. He then adds the token as a connector under **Organization settings > Claude Tag**, on the **Claude's connectors** tab, by selecting **GitLab** and pasting the token into **Claude's personal access token**. Adding the connector requires the Owner role or the Claude Tag Admin permission in the Claude organization.